**Q: What was Lokalise planning to do next with AI and Claude?**

The Lokalise case study on claude.com named two next steps for the localization platform. One was to use retrieval augmented generation (RAG) to tailor translations to individual customers' styles and context, with the aim of making its AI translations more personalized and accurate. The other was to use Claude to evaluate translation quality through the Multidimensional Quality Metrics (MQM) framework. That evaluation was meant to help customers decide which translations need review and which are ready for immediate publication. Both were described as plans at the time of the case study, not as features already delivered.